A rehearsal goes badly for a marina's berth-booking agent: the new server version, unpacked into a scratch folder, refuses to start. The harbor's IT contractor logs in with a shell that uses tight default file permissions.

Two preparation steps for a Docker Compose upgrade of self-hosted Claude Managed Agents to 0.20.0 were missed. The umask, the shell setting that limits permissions on newly created files, can't be stricter than `022`, or the new stack doesn't start. If it is stricter, fix it before extracting the archive:

```bash
umask 022
```

The scratch folder is the second problem. The upgraded stack runs from the place where the new archive was put, so the archive belongs in a permanent directory from the start.